A relaunch prompt followed by the new home screen, with Cowork still absent, was announced for certain Claude for Government members in release 2026.10.21.1, with a start date of November 9, 2026 (UTC). It may appear in Claude Desktop when three conditions hold together: **Chat in Claude Desktop** is turned on, **Cowork in Claude Desktop** is turned off, and nothing is chosen for **Claude Desktop home**.